**Q: One of our CI runners is pinned to an `ant` CLI version from the telemetry destinations beta, and nobody has time to upgrade it this month. Is it about to break?**

No. Claude API requests to the telemetry destinations API that carry the header `anthropic-beta: telemetry-destinations-2026-08-11` keep working, and that covers requests from the SDK and CLI versions released during the beta. A telemetry destination is the setting that tells the API which OTLP endpoint should receive your OpenTelemetry spans and how to authenticate with it.

Responses to those requests still use the beta's field names, so whatever parses them sees the same shape as before. When you do migrate, remove the header and switch your parsing to the new names. For example, `delivery_health.last_error` becomes `delivery_health.traces.last_error`.